Priya administers Slack for a university and believes that the research and teaching workspaces both belong to the same Claude organization. A lecturer still reports this reply in a channel the two share: "This channel is shared among several Claude workspaces, so Claude cannot respond here."

Claude Tag posts that refusal in two cases. One is a channel shared across Enterprise Grid workspaces that are paired to different Claude organizations. The other is when Claude can't confirm that the workspaces sharing the channel belong to one Claude organization. The message alone therefore doesn't prove to Priya that the pairings differ. The lecturer can continue by moving the conversation to a channel that belongs to a single workspace, or to a DM. A workspace paired to no Claude organization is a separate case.